Delete a Memory is a beta endpoint of the Claude API that removes one memory from a memory store. The request uses the HTTP `DELETE` method on this path:

```
DELETE /v1/memory_stores/{memory_store_id}/memories/{memory_id}
```

The path names the store first and the memory second, so each call targets exactly one memory inside one store. A successful call returns a confirmation object whose `type` is `"memory_deleted"`.